**A retirement warning for a model fixed long ago on Foundry**

To keep results steady, Ingrid fixed her data team's Claude Code setup on Microsoft Foundry to Opus 4.1 and then forgot about it. After an update, a colleague reports a warning that the model was retired.

The warning is expected. Claude Code 2.1.332 (November 25, 2026) started counting Claude Sonnet 4, Opus 4 and Opus 4.1 as retired on Microsoft Foundry. This had two effects. A pin, meaning a setting that fixes Claude Code to one model, warns that the model was retired when it names any of the three. Step-downs, in which Claude Code moves to an older model, stop above these three and do not land on them.

Ingrid should move the pin to a model outside that list, and she should not rely on any of the three as a fallback on Foundry.